**Splitting a task list into separate Slack threads**

Suppose you have five unrelated jobs and want each one handled in its own Slack conversation. From a thread in a channel, give Claude the list and request a thread for each item. Five top-level messages appear in the channel, one per job, with Claude's work in the replies under them, and links to all five arrive in your original thread. Claude Tag calls this fanning out work across threads, and it is meant for tasks that are independent of each other.